Before writing her own site rules for a knitting pattern finder, a developer wants a worked starting point that she can unit test with plain strings.

Anthropic's example URL policy for the browser toolset (beta, Claude Python and TypeScript SDKs) suits that, because its rules live in a separate boolean function: `is_allowed(url)` in Python, `isAllowed(url)` in TypeScript. It accepts `about:blank`. Anything else needs an `http` or `https` scheme and a listed host.

```python
ALLOWED_HOSTS = ("example.com", "iana.org")

# inside is_allowed, where parts is the parsed URL
host = parts.hostname or ""
listed = any(host == name or host.endswith(f".{name}") for name in ALLOWED_HOSTS)
return parts.scheme in ("http", "https") and listed
```

So `www.iana.org` passes as a subdomain, and `notiana.org` fails because the dot is missing. The policy raises `ToolError` when the function returns `False`. This example isn't production grade, and hardening it is her job.